# Questions and answers for new MCP Community Moderators

**What does a Community Moderator do in the Model Context Protocol (MCP) project?**
Moderators watch community channels, Discord and GitHub Discussions among them, for Code of Conduct violations. They triage and answer Code of Conduct reports and coordinate with one another so that enforcement stays consistent.

**Who qualifies, and who approves?**
You need Member status, with no extra waiting period beyond it, along with composure, good judgment, discretion in sensitive situations and a working knowledge of the Code of Conduct. One Core Maintainer or Lead Maintainer sponsors and approves you.

**Which actions can I take?**
For Code of Conduct violations you may warn, mute or temporarily ban a user. You receive moderation rights and tools on Discord and GitHub Discussions and access to private moderator channels.

**What happens with a serious or complex incident?**
Escalate it to the Core Maintainers.

**What if I am involved in the incident myself?**
Recuse yourself. Any incident you are party to goes straight to the Core Maintainers.

**What must I record?**
Record your moderation actions, and keep the details of incidents confidential.

**Does this affect my technical path?**
Moderation is a parallel track that you can combine with any other role. Technical advancement does not depend on it, and the work counts toward every role.

**How does the role end?**
You may step down whenever you choose. Core Maintainers may remove a moderator who fails to uphold moderation standards or who violates the Code of Conduct.